A new hire starts Monday, and Lucía realizes the module he will own has no written explanation at all. She wants consistent pages for each file without designing an outline from scratch.

The `/document` example in the command-development skill of the plugin-dev plugin (anthropics/claude-plugins-official) supplies the outline. It is a Claude Code slash command at `.claude/commands/document.md` with `argument-hint: [source-file]`, invoked like this:

```
> /document src/api/users.ts
```

The body tells Claude to include four parts. The overview gives purpose and responsibility, main functionality and dependencies. API documentation lists function or method signatures, parameter descriptions with types, return values with types, and exceptions or errors thrown. Usage examples cover basic usage, common patterns and edge cases. Implementation notes address algorithm complexity, performance considerations and known limitations. The result is to be formatted as Markdown suitable for project documentation.